**Decision Guide: Diagnosing a Zoom Video SDK App on Android**

These questions match a symptom to the checks recommended by the Android troubleshooting guide of the Zoom plugin, a partner-built Claude plugin in Anthropic's `knowledge-work-plugins` repository.

**Did the build break after you upgraded the Zoom Video SDK?**
Go back over dependency conflicts and packaging options. The guide also lists keep rules (instructions on what code shrinking must preserve) and the ABI (application binary interface) packaging configuration as settings to revisit.

**Is the token reported as invalid, or does joining the session fail?**
Confirm that your backend produced the token with the correct Video SDK key and secret. Three details need confirming as well: the session name, the role claims and the expiration window.

**Does your own video or audio fail to start?**
Inspect the app's runtime permissions and the OS-level privacy controls. Then look at timing, since the guide says to "Ensure start media calls happen after join success."

**Are the tiles that show remote participants failing to update?**
Validate the order in which your event listeners, the code registered to receive event notifications, are set up. Check what feeds the tiles too. According to the guide, updates should be driven by participant and media events rather than by static snapshots.

Order matters in the last two answers in different ways. For local media, the requirement is that the start calls come after a successful join. For remote tiles, the item to validate is the registration order of the listeners.